# Code review: a custom tool definition for the Claude Messages API

A pull request adds this entry to the `tools` array of a `POST /v1/messages` request:

```json
{
  "name": "find order.v2",
  "description": "Orders."
}
```

**The name breaks the pattern.** A custom tool's `name` is required, runs from 1 to 128 characters, and has to match `^[a-zA-Z0-9_-]{1,128}$`. Spaces and periods fall outside that set. The model calls the tool by this string, and it appears in `tool_use` blocks, the response blocks that represent a tool call.

**The schema is missing.** `input_schema` is required. It is a JSON Schema (draft 2020-12) object whose `type` is `"object"`, with optional `properties` and an optional `required` array of strings. It fixes the shape of the `input` that the tool accepts and the model produces.

**The description says too little.** Descriptions should be as detailed as possible, since more information about what a tool is and how to use it leads to better performance. Plain language can also reinforce important points in the schema.

**Consider `strict`.** With `strict: true`, schema validation on tool names and inputs is guaranteed.

The reviewer's suggested version:

```json
{
  "type": "custom",
  "name": "find_order_v2",
  "description": "Look up one customer order and return its status. Pass the order number exactly as printed on the receipt.",
  "input_schema": {
    "type": "object",
    "properties": {
      "order_number": { "type": "string" }
    },
    "required": ["order_number"]
  },
  "strict": true
}
```

The `"type": "custom"` line could be dropped or set to null, because that field is optional on custom tools.